With the Claude Console open in one tab and Idira in another, the developer of a plant-nursery care-tips bot is unsure which buttons register the bot's Idira identity.

This is Workload Identity Federation (WIF), where a token from Idira Secure Workload Access (SWA) is traded for an Anthropic access token. A wizard handles the Claude Platform side:

1. Open the Workload identity page at `platform.claude.com/keys/workload-identity`.
2. Click **Connect workload**.
3. Select **New provider**, then **Custom OIDC**.
4. Enter the federation issuer and federation rule values, and choose the service account that the bot acts as.

When it finishes, the wizard has created the rule and displays a test snippet. The developer copies the IDs from that snippet into the SDK environment variables on the bot's workload, such as `ANTHROPIC_FEDERATION_RULE_ID`. The same issuer and rule values can be sent to the Admin API instead of typed into the wizard.